**Q: How does the privacy-legal reg-gap-analysis skill break a regulation down, and what buckets does it sort things into?**

The skill, from Anthropic's claude-for-legal repository, lists every substantive requirement of the regulation as a discrete, numbered item with its citation and category. It defines six categories:

- **Notice:** what users must be told, which is privacy policy content.
- **Rights:** what users can ask for. The skill calls this DSAR-adjacent, referring to data subject access requests.
- **Security:** technical/organizational measures.
- **Vendor:** what must flow down to processors.
- **Consent:** opt-in/opt-out mechanics.
- **Governance:** DPO (data protection officer), impact assessments and record-keeping.

This extraction is the second step of the workflow, after scoping and before the diff against current state.